A maintainer of a long-lived software library doubts that an AI model could find anything serious in mature code. People have read such code for decades, and automated tools have run over it many times. Anthropic's cybersecurity solutions page gives a figure that speaks to this doubt. It credits Claude Opus with "500+ high-severity vulnerabilities found that survived decades of scrutiny and automated analysis." Two details matter for the maintainer. The count covers vulnerabilities rated high severity, and these were flaws that both long scrutiny and automated analysis had left in place. The number is Anthropic's own report about Claude Opus, and it describes the total found, so it makes no prediction about what would turn up in any one project.